**Q: I heard the title "agent manager" in a talk about Claude Code. I assume that's a pure engineering job, someone who writes agent code all day?**

It is only partly an engineering job. In its May 14, 2026 article on Claude Code in large codebases, Anthropic describes the agent manager as "a hybrid PM/engineer function dedicated to managing the Claude Code ecosystem." The role mixes PM work with engineering, and its subject is the Claude Code ecosystem inside an organization. Anthropic calls it an emerging role that exists in several organizations. For companies without a dedicated team, Anthropic names a smaller option, which is one person who owns the Claude Code configuration.